One Python client holding an organization-scoped Developer API key can direct different Claude API calls to different workspaces, as long as each call states its own workspace ID. Code using a key scoped to a single workspace can skip this. In the Claude Python SDK, the ID for an individual request travels in `extra_headers`:

```python
message = client.messages.create(
    model="claude-opus-5-6",
    max_tokens=1024,
    messages=[{"role": "user", "content": "Hello, Claude"}],
    extra_headers={"anthropic-workspace-id": "wrkspc_01AbCdEfGhJkLmNpQrStUvWx"},
)
print(message.content)
```